# Two engineers on trimming web search blocks from Claude conversation history

Priya and Tom maintain a chat service on the Claude Messages API with the `web_search_20250305` tool. Tom wanted smaller stored conversations.

**Tom:** Each `web_search_result` has a long `encrypted_content` string that nobody can read. Can I strip it before we resend the history?

**Priya:** No. The API decrypts that string in later requests to put the search results back into Claude's context. If it's missing or changed, the request fails with a 400 validation error.

**Tom:** What do I use for our logs, then?

**Priya:** The readable fields: `url` and `title` of the source page, and `page_age`, which says when the site was last updated, such as `"April 30, 2025"`. Copy them out and leave the block alone.

**Tom:** The citations on the `text` blocks repeat URLs. Surely those cost tokens.

**Priya:** A citation's `url`, `title` and `cited_text` don't count toward input or output tokens, and `cited_text` holds at most 150 characters. Citations are always enabled for web search. Each `web_search_result_location` object also has an `encrypted_index`, and that must be passed back in multi-turn conversations too.

**Tom:** So the assistant's content blocks return exactly as we received them.

**Priya:** Yes, and the same holds when a long-running search turn stops with `stop_reason: "pause_turn"`. We continue by sending the paused assistant message unchanged in a new request. If we ever enable Resumable Messages, which are in beta, we continue with the response's resumption token. A continuation that enables the feature and has no token can return a 400 error.